Output consistency, as a guardrail for Claude support chatbots, means preventing Claude from changing style or going out of character. The goal holds even when an interaction is long and complex. In Anthropic's example, where the chatbot is presented as Eva, Acme Insurance Company's assistant, that would mean remaining Eva in the same style throughout. Increasing output consistency is one of the additional steps that Anthropic recommends for strengthening a customer service chatbot's guardrails.